**Listing test cleanup and fallback for Claude connector sign-up**

Each listing test of sign-up from your connector (beta), where you add the connector from its live listing and click **Continue with Claude**, is meant to run as a new user. Repeating it takes three resets: remove the connector from Claude, delete the test account in your product, and log out. When the test fails, ask Anthropic support to turn off the **Continue with Claude** dialog box while you work on the cause.